Hollis built a Python research assistant for grant writers at a nonprofit. To let people pick up yesterday's thread, he saves each question and answer in a text file and pastes the whole thing into the next prompt. The searches the agent ran and what they returned are lost along the way.

The Claude Agent SDK already keeps this record as a session. A session is one conversation: the prompt history, the tool calls and their results, which the SDK writes to disk so that the conversation can be continued later with `resume=`. Hollis can drop the pasted transcript and resume the session instead. Once the agent is hosted in a container, those files have to survive restarts. The Claude Cookbook guide "Hosting your agent" (May 22, 2026) lists persisting session transcripts as a job of every deployment, and its architecture persists them to `/data`.